# How to see and cut the usage of a Claude Code project

A Claude Code project is one ongoing conversation in which Claude starts a thread, a full session of its own, for each task you send. Projects are in public beta on Pro, Max, Ultra, Team and Enterprise plans. Running threads and the project conversation both draw on your plan, so you reach usage limits sooner than with a single session, especially on Pro.

**1. Look at where the tokens went.** Open **Project settings** and select **Usage**. It breaks token use down by thread and shows how much went to the project conversation.

**2. Send new work to a fresh thread when the old one has sat idle.** When a follow-up reaches an idle thread, that thread re-reads its whole conversation. If it has been idle longer than the cache lifetime, ask Claude to start a fresh thread for the new work, which can use less. For example: "Start a new thread for the pagination bug instead of passing it to the old API thread."

**3. Match the model to the job.** For work that doesn't need the largest model, choose a smaller model, or set a lower effort level for threads.

**4. Limit how many threads run.** Ask Claude in the project conversation to run fewer threads at a time.

**5. Keep small questions in the conversation.** Ask Claude to answer small questions itself instead of starting a thread for them. The conversation still uses tokens of its own, and that share appears in **Usage** too.

After making a change, open **Usage** again to compare the per-thread figures and the conversation's share.